**When git 2.31 matters for Claude Code**

Version 2.31 is the git threshold to remember in two Claude Code situations. One is sending a local repository up to a cloud session from a macOS, Linux or WSL machine, which needs that release or a newer one. The other is running `claude plugin eval` on a machine where git is present, which has the same minimum. Claude Code otherwise treats git as an optional dependency. The command `git --version` prints the installed release for comparison against 2.31.